**Q: I'm new to this. Before I try any of the Claude Quickstarts projects I need an API key, right? And where would I get one?**

Yes, that's right. The projects in Claude Quickstarts, the collection in the GitHub repository anthropics/claude-quickstarts that helps developers start building on the Claude API, require a Claude API key. If you don't have a key yet, the repository's README points you to console.anthropic.com, where you can sign up for free. The README lists the key under its Getting Started heading as the requirement for using the quickstarts.